# How to add a Stop button to a streaming chat with the Anthropic TypeScript SDK

A chat interface that streams Claude's reply needs a way to end the stream early. These steps use `client.messages.stream()` from `@anthropic-ai/sdk`.

**1. Do not count on `timeout`.** For streaming requests (and file downloads), the `timeout` option limits only the wait for the response headers, and a stream that has begun keeps running past it. Non-streaming requests differ: the API sends headers once the response is complete, so the limit spans Claude's whole response time and the reading of the body.

**2. Connect the button to `abort()`.**

```typescript
const stream = client.messages.stream({
  max_tokens: 1024,
  messages: [{ role: "user", content: "Hello, Claude" }],
  model: "claude-opus-5-6"
});
const onStop = () => stream.abort();

await stream.finalMessage();
console.log(stream.request_id);
```

**3. Expect `APIUserAbortError`.** The SDK throws it after `abort()` on such a stream, and also when a request is cancelled through the `signal` request option, which takes an `AbortSignal`. No connection failed and no error response arrived, yet a check for `APIError` matches it. Handle the abort separately so that a deliberate stop is not displayed as an outage.

**4. Record the request ID from the stream.** A message assembled from a stream lacks `_request_id`. Read `stream.request_id` inside a `text` event handler, or after `await stream.finalMessage()` as shown.

**5. Decide how much silence to tolerate.** A started stream fails by default after 5 minutes without data. `streamIdleTimeout`, set on the client or a request, changes this in milliseconds, and `null` removes the limit. Node.js `fetch` enforces a separate 5-minute limit, so a longer allowance there needs both settings:

```typescript
import { Agent } from "undici"; // version 7

const client = new Anthropic({
  streamIdleTimeout: 15 * 60 * 1000,
  fetchOptions: { dispatcher: new Agent({ bodyTimeout: 15 * 60 * 1000 }) }
});
```